Account details, campaigns, catalog items, events, metrics, flows, lists, segments, images and profiles are ten subject areas that one Claude marketplace plugin spreads across 24 listed tools. Some areas have a single tool, such as `get_catalog_items` for catalog items or `upload_image_from_url` for images, while others have several. The plugin with this set of 24 tools is Klaviyo.